# Collaborative Zoom Apps: An Introduction

The Zoom plugin is a Claude plugin for planning, building and debugging Zoom integrations. It lives in the partner-built folder of Anthropic's knowledge-work-plugins repository on GitHub, and among its use-case guides is one titled Collaborative Apps.

That guide defines a collaborative Zoom App by its shared state: several participants in a meeting work with the same state at the same moment. The guide's shorthand for the idea is "like Google Docs for Zoom meetings", and the examples it gives are shared whiteboards, polls, text editors and dashboards.

Building such an app draws on two of the plugin's skills. The primary one is zoom-apps-sdk, specifically its Collaborate Mode and App Communication material. The second is oauth, which covers authentication. The guide writes the sequence as a skill chain:

```
zoom-apps-sdk (Collaborate + Communication)  -->  oauth (authorization)
```

Because every participant works on the same state, the app needs a way to synchronize it. The guide describes three synchronization patterns and rates each by complexity. SDK messaging is rated low, server relay is rated medium, and CRDT sync, where CRDT refers to conflict-free synchronization, is rated high.

For a codebase to read alongside these patterns, the Collaborative Apps guide links a sample app at https://github.com/zoom/zoomapps-texteditor-vuejs.